A `ClaudeModel`'s capabilities describe five things that the model may accept: sampling parameters, effort levels, adaptive thinking, structured output and image input. In Claude for Foundation Models, the beta Swift package for Apple's OS 27 betas, compiled-in constants such as `.opus5_5` already carry the correct values. Manual declaration is needed only for an ID that has no constant.

```swift
ClaudeLanguageModel(name: .opus5_5, auth: auth)
```